Workspace member management, meaning adding users to or removing them from individual workspaces, isn't currently available on Claude Platform on AWS. Access is controlled by AWS IAM policies on workspace ARNs, which have this format:

```text
arn:aws:aws-external-anthropic:{region}:{account-id}:workspace/{workspace-id}
```

Organization membership follows the same pattern. Parts of the Admin API are unavailable on the platform, and AWS IAM manages membership in its place.